**Python code to save everything an agent produced?**

*The turn is over and outputs have synced on our self-hosted Claude Managed Agents server. What's the Python SDK code to pull the files to disk?*

List files scoped to the session, skip those that aren't downloadable, and stream the rest:

```python
client = Anthropic()
session_id = os.environ["SESSION_ID"]
betas = ["managed-agents-2026-04-01", "self-hosted-files-2026-12-09"]

for file in client.beta.files.list(scope_id=session_id, betas=betas):
    if file.downloadable:
        with client.beta.files.with_streaming_response.download(
            file.id, betas=betas
        ) as content:
            content.stream_to_file(file.id)
        print(f"Saved {file.filename} as {file.id}")
```

`scope_id` takes the session ID, and both calls carry `betas`. Each output is written to a local file named after its ID. The client must point at your server, where the Files API is in preview.